**When reported accuracy disagrees with the judge's verdicts**

Accuracy fell from 1.0000 at question 10 to 0.9000 at question 20 in one recorded RAG evaluation, yet Claude 3.5 Sonnet, acting as judge, had returned `<is_correct>true</is_correct>` for all ten questions in between. Two of its explanations contained literal tag names (`<thinking>`, `<answer>`, `<examples>`), and those two questions logged errors like this one:

```
ERROR:root:XML parsing error: mismatched tag: line 9, column 182
```

The run, shown in the Claude Cookbook guide "Retrieval augmented generation" of July 2, 2024, illustrates a pitfall of parsing an LLM judge's verdict as XML.